**Q: Can I use a hook to give Claude Code guidelines on how to think through certain kinds of requests?**

That job belongs to a skill. Skills are the right choice over hooks for knowledge that informs how Claude handles requests and for guidelines that affect Claude's reasoning. A skill activates based on what you are asking, and its instructions then join the conversation.

Hooks in Claude Code serve another purpose. They are event-driven, firing on things like file saves and tool calls, and they suit automated operations such as running a linter on save or validating input before specific tool calls.